**Where to find an MCP tunnel's token**

To obtain the token of an Anthropic MCP tunnel, use the Console or the API. Terraform is not a place to look for it. The Anthropic Terraform provider (`anthropics/anthropic`) represents tunnels, the routes by which Anthropic reaches MCP servers in private networks, with a data source whose attributes leave the token out, so Terraform never stores the value. That data source is `anthropic_beta_tunnel`.